`id`, `status`, `paused_reason` and `schedule` are fields of the deployment object returned when a Claude Managed Agents (beta) scheduled deployment is created. The `id` starts with `depl_`. Inside `schedule`, next to the cron settings, are `last_run_at` and `upcoming_runs_at`. The latter lists the next fire times and is the field to read to confirm that the schedule parsed as intended.

```json
{
  "id": "depl_01xyz",
  "status": "active",
  "paused_reason": null,
  "schedule": {
    "type": "cron",
    "expression": "0 20 * * 5",
    "timezone": "America/New_York",
    "last_run_at": null,
    "upcoming_runs_at": ["2026-05-09T00:00:00Z", "2026-05-16T00:00:00Z", "2026-05-23T00:00:00Z"]
  }
}
```